One developer's laptop at a fintech startup keeps showing that old Claude Code transcripts aren't being cleared. The IT lead, Marcus, sees skipped cleanup runs from that machine in the telemetry backend.

He should read `skip_reason` on the `claude_code.retention_sweep` OpenTelemetry event (Claude Code v2.1.227 or later). Two values point to broken settings:

- `"settings_unknowable"`: Claude Code couldn't read or parse a settings source, so `cleanupPeriodDays` or `desktopSessionCleanupPeriodDays` might hold a value it can't see.
- `"settings_invalid_key_set"`: the settings have validation errors and one of those two keys is explicitly set, so using the default could delete or keep files contrary to that setting.

The remedy is the same for both. On that laptop, run `/status` in Claude Code, fix any settings error it reports, and a later session can then run the sweep.